To turn its lessons from building and shipping agents into something reusable, Vercel was releasing an agent-building framework, Andrew Qu told Anthropic. Qu, the company's Chief of Software and the creator of the skills.sh registry, said that skills are among the framework's core pieces. He brought it up when asked whether teams were starting to build whole agents out of skills. The framework is called eve.